**Feeding scan findings to GitHub code scanning**

GitHub code scanning and other tools that read the SARIF standard can take in the results of a Claude Security plugin scan from Claude Code, because the scan writes its findings as a log in SARIF version 2.1.0. Findings are classified by CWE weakness category. You'll find this log in the scan's timestamped directory, `CLAUDE-SECURITY-<timestamp>/`, under the file name `CLAUDE-SECURITY-RESULTS.sarif`.